Shipping features, fixing bugs and delighting users faster are the outcomes that, in Anthropic's view, engineering teams care about. Anthropic says it has found pull requests to be a close proxy for those outcomes, while acknowledging that pull requests on their own measure developer velocity incompletely. It set out this position on January 29, 2026, when introducing contribution metrics in Claude Code.